Devon coaches a youth soccer league and had Claude build a page showing the season's fixtures. He has never used a terminal or a code repository, and he wonders how parents will ever see the page outside his chat window.

With the Nimbus Land plugin from the Claude marketplace connected, its listing says he only has to type:

```
Deploy this to Nimbus Land
```

According to the listing, Claude then puts the artifact, page, app or project online and gives back the link, which Devon can send to the parents. The listing adds that no Git repository or command line is needed, so his lack of experience with developer tools does not block the deployment.